**Stopping the approval prompts in a throwaway project**

Felix is experimenting in a scratch project he plans to delete. Claude Code keeps pausing to ask whether it may proceed, and he has been approving each request without reading it.

The CLI flag `--dangerously-skip-permissions` skips permission prompts. It is equivalent to `--permission-mode bypassPermissions`, so these two commands start the same mode:

```bash
claude --dangerously-skip-permissions
claude --permission-mode bypassPermissions
```

One behavior deserves attention before Felix uses it on unattended work. The `--bg` flag starts a session as a background agent and returns immediately. For sessions started with `--bg`, the bypass mode persists when the supervisor restarts the session, so a restart does not bring the prompts back. Felix should combine the two flags only when he accepts that the background session will keep running in that mode.